**Test plan: citation settings and empty searches for Claude `search_result` blocks**

*Scope.* The plan covers a library catalog assistant on the Claude Messages API with `claude-opus-5-6`. A `search_result` block supplies text together with a `source` and `title` that citations repeat.

*Fixtures.* Cases 1 to 5 put two fixed results, A and B, directly in the user message. Top-level results are recommended for testing citation behavior because the content is known in advance; the same method serves pre-fetched results and batches of results. "On" means the block includes `"citations": {"enabled": true}`. Prompts ask for prose, since a request for only JSON might produce few or no citations.

| Case | A | B | Web search tool | Expected outcome |
| --- | --- | --- | --- | --- |
| 1 | field omitted | field omitted | absent | Valid; citations are disabled by default |
| 2 | on | on | absent | Valid; text blocks that draw on A or B carry citations |
| 3 | on | off | absent | Error; settings must match across the request |
| 4 | on | on | enabled | Valid |
| 5 | off | off | enabled | Not allowed; every block needs citations on |

Cases 1 and 5 form the important pair. Disabling citations everywhere is permitted until the web search tool joins the request, and from then on enabling them everywhere is the only option.

*Case 6: the catalog tool finds nothing.* Replay a conversation in which the custom tool's result is this block:

```json
{"type": "text", "text": "No results found."}
```

The handler passes if it returns such a plain description and raises no error. The expected behavior is that `claude-opus-5-6` explains the empty result to the user and the conversation carries on. Repeat the case with the catalog unreachable and a text block describing that failure.